**Replacing the Agent SDK's default system prompt completely**

To run a Claude Agent SDK agent on instructions that you wrote and nothing else, pass them as a plain string. The default prompt is replaced in full, so any tool guidance and safety instructions the agent still needs become your responsibility. Large prompts in Python should come from a file, since an oversized string fails at process spawn. The option that takes the string is `system_prompt` in Python and `systemPrompt` in TypeScript, written `options: { systemPrompt: customPrompt }`.

```python
from claude_agent_sdk import ClaudeAgentOptions

custom_prompt = """You are a Python coding specialist.
Follow these guidelines:
- Use type hints for all functions"""

options = ClaudeAgentOptions(system_prompt=custom_prompt)
```